A monthly spend limit is one of three things that admins configure when bringing Claude into Slack as a teammate. The other two are pairing the product with a Slack workspace and granting it access to tools. These admin steps make up the setup of Claude Tag, which Anthropic announced as a beta for Team and Enterprise accounts on June 23, 2026.